**Q: I run a few shops and mostly care about how people find us locally: calls, directions, reviews, that sort of thing. Does the Windsor.ai for Web Analytics plugin for Claude touch any of that?**

Yes, through its google-business-profile skill, which works with Google Business Profile through Windsor.ai. The skill covers location views, clicks, calls, direction requests and search keywords. Reviews and ratings are included too, along with local posts and photos. It is not limited to reading data: the Windsor.ai for Web Analytics listing in the Claude marketplace also mentions "confirmed changes", such as publishing or updating.